Where does a tenant's note about a dripping faucet go? The developer of an apartment maintenance portal has an assistant set up and a conversation started, and is scrolling through autocomplete on the stored assistant in search of a way to talk to it.

Claude Managed Agents separates the agent, which is the reusable configuration, from the session, which is a run of it. A user message is an event addressed to the session by its ID. In the Anthropic Go SDK it goes through `client.Beta.Sessions.Events.Send`, wrapped as the `OfUserMessage` variant of the union type `anthropic.BetaManagedAgentsEventParamsUnion`:

```go
note := anthropic.BetaManagedAgentsEventParamsUnion{
    OfUserMessage: &anthropic.BetaManagedAgentsUserMessageEventParams{
        Content: []anthropic.BetaManagedAgentsUserMessageEventParamsContentUnion{{
            OfText: &anthropic.BetaManagedAgentsTextBlockParam{
                Text: "The kitchen faucet in unit 4B is dripping",
            },
        }},
    },
}
_, err = client.Beta.Sessions.Events.Send(ctx, session.ID, anthropic.BetaSessionEventSendParams{
    Events: []anthropic.BetaManagedAgentsEventParamsUnion{note},
})
if err != nil {
    panic(err)
}
```

A portal that shows the reply live opens the session's event stream first, since that stream delivers nothing from before it opened.